**`sandboxclaims` lookup on Kubernetes other than GKE**

`sandboxclaims` are where you find a session's sandbox when self-hosted Claude Managed Agents runs on Kubernetes other than GKE. The claim's `status.sandbox.name` gives the sandbox's name, and the sandbox's `agents.x-k8s.io/pod-name` annotation gives the pod's name where the two differ. After pausing the session's agent, run:

```bash
SANDBOX=$(kubectl -n cma get sandboxclaims \
  -l anthropic.com/session-id=sesn_local_011CZkZAtmR3yMPDzynEDxu7 \
  -o jsonpath='{.items[*].status.sandbox.name}')
POD=$(kubectl -n cma get sandbox "${SANDBOX:?}" \
  -o jsonpath='{.metadata.annotations.agents\.x-k8s\.io/pod-name}')
kubectl -n cma delete pod "${POD:-${SANDBOX:?}}" --grace-period=1
```

Delete only the pod, since `/workspace` goes with the `sandboxclaim` and `sandbox` objects.